No payment is made, no account change is applied and no application is submitted on a customer's behalf when Claude works with their Bajaj Finance account through the marketplace connector. Retrieval of the customer's information is the limit of what it does. The listing puts it this way: "It retrieves your information but never makes payments, changes your account, or submits applications on your behalf." This read-only design is a stated property of the Bajaj Finance connector for Claude.